The Early Reachability Audit, stage 2 of the Claude Security plugin's attack-surface-analysis pipeline, feeds the stages on either side of it. An unintended-early path is one that runs before a security boundary although nothing about its function requires that. The audit marks such a path as a candidate for gating in a future stage-1 run when two conditions hold: the default configuration reaches it, and default functionality does not use it. The authentication boundary and state guards that the audit records go into the handoff as enforcement points for stage 3.